Autocomplete shows a podcast-app developer a list of Claude model names in her Go editor, and Claude Opus 5.6 is not among them. She concludes that her library cannot use it and nearly settles on an older model for episode summaries.

What she sees are the typed `anthropic.ModelClaude*` constants shipped with the Anthropic Go SDK. They lag model launches, so a given SDK release may have constants only for previous-generation models. A model should not be chosen because it has a constant. `anthropic.Model` is an alias for `string`, and the string id works for every model on every SDK version:

```go
params := anthropic.MessageNewParams{
    Model:     "claude-opus-5-6",
    MaxTokens: 16000,
    Messages: []anthropic.MessageParam{
        anthropic.NewUserMessage(anthropic.NewTextBlock("Summarize this episode.")),
    },
}
```

If she still wants a typed constant for a current model, she should check the SDK release notes before assuming one exists.